A best round of 0 in an eval hill-climbing loop's state file means the baseline, the Claude-powered app as it was before any change, because `best.round` counts from zero. That field may be omitted, like almost everything in the file. The report infers its metrics and performance columns unless `metrics` and `perf_fields` override them. The exception is the data split: `train_ids` and `test_ids` must be present in `_state.json`.

```json
{ "train_ids": ["case_01"], "test_ids": ["case_02"] }
```